When a feature request is vague, three questions are meant to settle it: what problem the user is solving, what the feature should do, and which constraints or requirements apply. Claude is instructed to ask them only if the feature is unclear, after setting up a todo list covering every phase, and then to summarize what it understood and get the user's confirmation. These steps form Discovery, Phase 1 of the `/feature-dev` command from the Feature Development Plugin in the GitHub repository anthropics/claude-plugins-official.